`/ip-legal:takedown`, a skill in the ip-legal plugin of Anthropic's claude-for-legal repository, includes a jurisdiction check because DMCA §512 is US federal law. Claude is told to raise a flag before drafting if the service provider, the content or the infringer sits outside US jurisdiction. In such cases an EU DSA (Digital Services Act) notice, a UK OSA (Online Safety Act) notice or a local-regime instrument may be needed, either instead of a DMCA notice or in addition to one.